The Ory Agent Plugin for Claude Code lists six skills: ory-auth-setup, ory-build-agent, ory-build-integration, ory-contribute-integration, ory-e2b-sandbox and ory-local-dev. Each skill carries a description of the job it performs. Between them they cover setting up authentication with Ory Network, building an AI agent, adding or contributing Ory Network integrations, scaffolding an E2B sandbox, and running a local Ory stack.